**What exactly is a "desktop extension" in Claude Desktop? Is it like a browser plugin?**

It's better to think of it as a packaged server. A desktop extension is an installable package that runs a Model Context Protocol (MCP) server locally, on your own machine. Through that local server, Claude Desktop gets secure access to three kinds of things: your local resources, your internal systems and your personal tools.

The "local" part is what defines it. Because the MCP server runs on the computer in front of you, you avoid the complexity of remote infrastructure. You install the package in Claude Desktop, and the MCP server inside it runs right there.